An interactive-fiction game lets players rewrite an earlier line of dialogue and continue the story from there. The developer changes the stored turn and resends the whole conversation to Claude Sonnet 5.6. The Claude API replies with a 400:

```
Invalid signature in thinking block ... bound to a different conversation
```

The resent history includes thinking blocks, the content that holds the model's earlier reasoning. Replaying an edited history together with those blocks triggers the error.

Which models do this depends on the version. Claude Fable 5.2, Claude Mythos 5.2, Claude Opus 5.6 and Claude Sonnet 5.6 return it on every account. Claude Fable 5.1, Claude Mythos 5.1, Claude Opus 5.5, Claude Sonnet 5.5 and Claude Haiku 5.5 return it with preserved thinking. The lasting fix for the game is to stop editing history and keep the transcript append-only.